**Never set any MCP timeout in my TypeScript worker code. Does a stuck call just wait forever?**

No, it ends after about a minute. With the TypeScript SDK on a Claude Managed Agents self-hosted worker (the feature is in beta), a call to a wrapped MCP server that hangs is caught by the MCP SDK's default request timeout. Once that default fires, the hung call turns into an error tool result.

That minute comes from the MCP SDK's default, and it applies when your MCP client has no timeout of its own. The figure is specific to TypeScript: Python and Go workers in the same situation wait 325 seconds for the worker's tool call limit. Configure a timeout on the client if a minute is the wrong wait for your tools.